**Q: I switched Claude Code to Accept Edits, which I understood to mean "approve everything". It still stopped to ask before running a shell command. Is that a bug?**

That is the intended behavior. Accept Edits mode auto-approves file edits for the rest of the session, and only file edits. Other actions, shell commands among them, still prompt for your approval.

The mode fits a particular moment in the work: you trust the direction Claude is taking and no longer want to confirm every diff. Edits then go through without a prompt, while you still get to approve a command before it runs. You toggle Accept Edits with Shift+Tab, the shortcut that cycles through Claude Code's permission modes.